**Q: Which tools in Claude's Evernote plugin deal with notes, and which deal with tasks?**

Both groups appear in the tool list on the Evernote plugin's page in the Claude marketplace. The note tools include `create_note`, `get_note`, `edit_note`, `delete_note`, `restore_note` and `move_notes`. The task tools include `create_task`, `get_task` and `delete_task`. One detail of the naming is that `move_notes` is plural, while the other five note tools named here use the singular "note". All of these tools belong to the Evernote MCP server, which connects a user's Evernote account to their AI tools.